`MaxTokens` affects the default timeout of a non-streaming request in the Anthropic C# SDK. The standard limit is 10 minutes. When `MaxTokens` is below 20,000, the SDK uses a shorter timeout, which goes down to 30 seconds. The request below falls in that shorter range because 1024 is under the threshold:

```csharp
MessageCreateParams parameters = new()
{
    MaxTokens = 1024,
    Messages = [new UserMessageParam { Content = "Hello, Claude" }],
    Model = Model.ClaudeOpus5_6,
};
```

These figures describe the defaults for non-streaming Claude API requests.